`_request_id` is a property on the objects returned by most Anthropic Python SDK methods, including `client.messages.create()`. The SDK sets it from the `request-id` response header. Include its value when reporting a request to Anthropic.

```python
from anthropic import Anthropic

client = Anthropic()
message = client.messages.create(
    max_tokens=1024,
    messages=[{"role": "user", "content": "Hello, Claude"}],
    model="claude-opus-5-6",
)
print(message._request_id)  # for example, req_018EeWyXxfu5pfWkrYcMdjWG
```